**Q: My Claude Code skill has one rule that must apply on every single file edit. Claude follows it in the first reply, then drifts. Should I word it more forcefully?**

For a rule that has to hold every time, take it out of the skill and turn it into a hook. Claude Code runs a hook when its event occurs, for example before a file edit, and this happens regardless of whether Claude is following the skill at that moment.

You can define the hook in either of two places:

- a settings file
- a plugin's `hooks/hooks.json`

Rewording is the fix for a different problem, namely guidance that Claude should apply with judgment.